**The Claude for Sheets workbook template**

The Claude for Sheets workbook template was a pre-made workbook from Anthropic. A user could get started with Claude for Sheets by making a copy of it. This route is the reference answer to one question in the evaluation set of the Claude Cookbook guide on retrieval augmented generation, which was published July 2, 2024 and written for Claude 3-era models.